Having Anthropic bill for Claude usage that happens inside a cloud provider's product is possible through a beta feature called linked billing. It is open to a customer whose Claude Platform organization is billed directly by Anthropic; that customer links the organization within the product, and Anthropic then charges for the Claude usage there. One Claude Marketplace listing that supports this arrangement is Railway.